Every time a product planner at an appliance maker needs survey numbers, she files a request and waits for someone to extract them by hand. With a planning meeting close, she wants to compare two countries and several buyer groups, then set the results beside her company's own sales figures.

According to its Claude Marketplace listing, the Morning Consult plugin gives "direct, on-demand answers without waiting for manual data pulls." The listing names three kinds of work that users can do with it: analyze trends, compare markets and consumer groups, and layer Morning Consult insights with internal data.

The third carries a condition. The internal data has to be available in the user's AI environment. For the planner, the sales figures must already be accessible there before she can combine them with Morning Consult's findings.